A name of up to 64 characters and a description of up to 1024 characters are all that Claude sees of a Skill at first. Those two values make up the metadata of a Claude Skill, a package of instructions, code and resources laid out as a directory with supporting files. Authors write the name and description in the YAML frontmatter of the directory's main file, SKILL.md.